Two details trouble a developer building a bike-share rebalancing tool: how to tell a Claude agent's run which uploaded trip log to use, and how to choose where that log appears. Several logs have been uploaded, and she wants whichever one she picks to land at the same location.

A single builder in the Anthropic Java SDK answers both questions. `BetaManagedAgentsFileResourceParams`, from `com.anthropic.models.beta.sessions`, describes a file resource for a session in Claude Managed Agents (beta):

```java
import com.anthropic.models.beta.sessions.BetaManagedAgentsFileResourceParams;

var tripLog = BetaManagedAgentsFileResourceParams.builder()
    .fileId(file.id())
    .mountPath("/data.csv")
    .build();
```

`.fileId(...)` points to the uploaded file, using the ID that `client.beta().files().upload(...)` returned. `.mountPath(...)` decides the path at which the file is mounted, here `"/data.csv"`. She can vary the first value and hold the second constant, then pass the object to `addResource` on `SessionCreateParams`.